**Annotated snippet: what the word `beta` in this Python call implies**

This Python SDK call creates a Claude Managed Agents agent on `claude-opus-5-6` with a single custom tool:

```python
agent = client.beta.agents.create(
    name="Weather Agent",
    model="claude-opus-5-6",
    tools=[
        {
            "type": "custom",
            "name": "get_weather",
            "description": "Get current weather for a location",
            "input_schema": {
                "type": "object",
                "properties": {
                    "location": {"type": "string", "description": "City name"},
                },
                "required": ["location"],
            },
        },
    ],
)
```

**`client.beta`.** Managed Agents is in beta, and its required beta header is `managed-agents-2026-04-01`. Beta headers give access to experimental features and new model capabilities ahead of their arrival in the standard API.

**`model=`.** Picking another model does not lead out of beta. The agent toolset, meaning the built-in tools such as `bash`, `edit` and `glob`, has beta status on every model. It also has that status on each platform: the Claude API, Claude Platform on AWS and Amazon Bedrock.

**`tools=`.** This agent has no built-in tools. Enabling the full set uses the identifier `agent_toolset_20260401`. It contains the same date as the header, yet the two strings do different jobs: one names the toolset in the agent configuration, and the other is the beta header. For that toolset, the Claude API and Claude Platform on AWS offer identical support, namely the Managed Agents API, beta status and all models.

**What comes after the call.** The agent uses its tools inside a session. Sessions hold state, and a session's transcript is kept until you delete it, so code that starts sessions should have a plan for removing transcripts it no longer wants.